**`_slice` and per-tool column tuples**

`_slice(cid, cols)` is a Python helper in the example claims agent of the Claude Cookbook's Cost Optimization guide. It looks up one wide claims row by claim ID and returns only the requested columns as a JSON string, using an empty string for any missing value. Tools have their own column tuples, so `check_fraud_signals` returns just three fields to Claude instead of the whole record. This keeps tool-result payloads scoped. `CLAIMS` is a dict of rows keyed by claim ID.

```python
_FRAUD_COLS = ("siu_score", "indicators", "fraud_note")

def _slice(cid, cols):
    return json.dumps({k: CLAIMS.get(cid, {}).get(k, "") for k in cols})

_slice("CLM-001", _FRAUD_COLS)
```